**I can't find any way to make a new Workspace in the Claude Console. Where is it?**

Check your role first, because creating a Workspace, a space that separates API resources by use case, is restricted to Organization Admins. If you are one, log in to the Claude Console and do the following:

1. Open the Workspaces page at platform.claude.com/settings/workspaces.
2. Click "Create workspace", which takes you to platform.claude.com/settings/workspaces/new.
3. Type a name and pick a color. The color makes the Workspace easier to recognize in the Console.
4. Click "Create workspace" once more to finish.

The new Workspace then shows up in the Workspaces list. An organization is limited to 100 Workspaces.